Every night a craft brewery's agent has Claude log tank readings into control-room software over VNC. The developer's shutdown code drops the VNC connection first and cleans up the rest afterwards, and she suspects that an action could still be running when the connection goes away.

The order should be reversed. Her driver subclasses `BetaAbstractComputerToolset20260801`, the beta class for the computer use tool in the Anthropic Python and TypeScript SDKs. When such a driver overrides `close()`, the parent's `close()` comes first, so that no call is still using the desktop, and the display connection is released only after that. In TypeScript the parent call is awaited. `display` is her own VNC wrapper.

```python
def close(self) -> None:
    super().close()
    self.display.close()
```

```typescript
override async close(): Promise<void> {
  await super.close();
  await this.display.close();
}
```